"What is this list based on, and what got left off?" asks the co-owner of a landscaping firm when her partner shows her a set of prospective clients.

The chat summary written by the lead-finder skill in Anthropic's Small Business plugin answers at both ends. Under the skill's output template, it opens with the number of companies and one sentence on what the customer profile turned out to be. It closes with a part headed "About this list":

```
Built from <n> of your customers. Profile: <one line>.
Sourced via <Apollo | web research>. <count> companies met the bar; <n> more
were found and cut for weak fit.
```

She can read there how many of the firm's own customers the list was built from, the profile in one line, whether Apollo or web research supplied the companies, how many qualified, and how many more were found and cut.